Consider a multi-turn Claude API thread that extracts contact details on one turn and then switches to a different schema to categorize the lead. Any prompt cache that the thread had built up is invalidated at the switch. The cause is the edit to the structured outputs setting that defines Claude's JSON response format, the request field `output_config.format`.